Replying `allow` to each and every paused tool call is the mistake to avoid when writing an event loop for Claude Managed Agents. Such pauses are requests for the developer's approval, and the code that streams session events is where they get answered. If nobody is present to look at the run, the correct response is `deny`. The configuration under which these pauses can occur is the `auto` permission policy, written in a Python toolset entry as `"permission_policy": {"type": "auto"}`.